Omar, who leads a support escalation desk, reads incident updates under pressure. He is unsure whether forcing an assistant into fixed headings helps or is only decoration, and he would like evidence before adopting a format.

The SRE / Incident Response Agent breakout of Anthropic's agent-sdk-workshop repository offers a ready comparison. Its starter system prompt, the standing instructions for the agent, contains a structured output template with four parts: IMPACT, TIMELINE, HYPOTHESIS and NEXT STEPS. The workshop suggests removing that template to see whether the output gets muddier.

Omar starts the breakout from the repository root with `./workshop breakout sre-agent` and sends "checkout is alerting on error rate, investigate" with the starter prompt intact. He then deletes the template from the system prompt, sends the same message about the mock checkout incident, and compares the two reports.